**Investigation log (illustrative): a research assistant that seems to forget its reasoning**

*Setup.* The app calls `claude-opus-5-6` on the Claude API with preserved thinking. It compacts long chats, attaches documents by URL, and uses an MCP server. A thinking block fails the prefix check when something before it changed after Claude produced it.

*09:10.* There is no error yet, only a suspicion, and no Claude Code. The method for this case is to capture one conversation's request bodies. I picked a chat with both a compaction and a tool change, although either one qualifies.

*09:40.* I compared each body with the previous one and left out the new turns. One stands out: the request that carries the compaction block still holds the messages the block summarizes.

*10:05.* A colleague forwards a 400 error from another chat: "The block is bound to a different conversation", with no change named. An error like that leaves us to compare the requests ourselves. A compaction block sent without removing the summarized messages is one cause of it, which fits what I saw at 09:40.

*11:30.* The compaction code is fixed. A new session, sent with the beta header `thinking-binding-controls-2026-08-01`, still returns a `prefix_binding_mismatch` entry in `input_transformations`, yet `system`, `tools`, and `messages` look the same as when the block was produced.

*11:45.* Three candidates remain when nothing differs. An image or document URL may now serve different content. The MCP server's tool list may have changed. A thinking block may have been left out, moved, or put back.

*12:20.* It was the first one: the document behind an attached URL had been edited between turns.